**The DEPENDENCIES comment**

The marketplace-considerations reference in the command-development skill (plugin-dev plugin) recommends documenting a Claude Code slash command's dependencies in an HTML comment. The comment splits required tools from optional ones and states that feature availability depends on what is installed:

```markdown
<!--
DEPENDENCIES:
  Required:
  - git 2.0+: Version control
  - jq 1.6+: JSON processing

  Optional:
  - gh: GitHub CLI (for PR operations)
  - docker: Container operations (for containerized tests)

  Feature availability depends on installed tools.
-->
```

In this example git and jq carry minimum versions, while gh and docker are optional.